**Q: I figured passing the default workspace's ID to the Admin API key list would act as a catch-all for our Claude org. Why are keys missing?**

The default workspace is no catch-all for this filter: its ID returns only the keys scoped to the default workspace. A key scoped to the organization, which can work in several workspaces, is left out under every `workspace_id` value. Drop the parameter and the list includes every Developer API key that your credential can list, organization-scoped ones included. In the Python SDK:

```python
client = anthropic.Anthropic()

# Active keys in one workspace; organization-scoped keys are excluded
workspace_keys = client.organization.api_keys.list(
    limit=10, status="active", workspace_id="wrkspc_01JwQvzr7rXLA5AGx3HKfFUJ"
)

# No workspace filter
all_keys = client.organization.api_keys.list(limit=10)
```

Iterating over either result fetches more pages as needed.